Outreach-composer, a skill in Anthropic's Small Business plugin, requires every message in a sequence to add something new. It lists four ways to give a touch a fresh reason to exist: a different angle, a relevant result, a genuinely useful piece of information, or a clean close-out. The skill explains that a follow-up whose entire content is "just bumping this" trains people to ignore the sender.